Kwame's Model Context Protocol (MCP) server runs over stdio, and he hands it an API key through a script he wrote himself. The authorization spec doesn't seem to describe his setup.

His reading is right: MCP authorization is currently specified at the HTTP transport level. For that reason the MCP Authorization Interest Group covers credentials for non-HTTP transports, meaning patterns for stdio, WebSocket, and future transports where the HTTP authorization spec does not directly apply. Kwame can describe his script in a thread in the `#auth-ig` channel on the MCP Contributors Discord and compare it with other patterns. The Transports WG (working group) is a related group, because changes to transports affect where credentials are carried. Transport security itself, such as TLS, mTLS, and certificate handling, belongs to the Transports WG.